**Keeping a Claude Agent SDK database agent from modifying data**

When an agent writes its own SQL, nothing guarantees that every statement is a read. If a Claude Agent SDK agent reaches Postgres through the DBHub MCP (Model Context Protocol) server with no restriction, an `UPDATE` or `DELETE` it produces will actually run. The safeguard is applied on the DBHub side: the server can be told to refuse `INSERT`, `UPDATE`, `DELETE` and DDL statements, whatever the agent sends. The setting is `readonly = true`, placed in the DBHub configuration file under the `[[tools]]` entry for the `execute_sql` tool.